**`fallbacks` on Claude Haiku 5.5**

`fallbacks` gives no rerouting on Claude Haiku 5.5, which has neither server-side fallback nor fallback credit. The outcome in the Claude API depends on the value. A list of models returns a 400 error. The value `"default"` leaves a declined request declined. You can still resend the refused request to another model yourself, and that retry pays the full price of writing the fallback model's cache.